**Q: Progress updates from Claude: every model? And do they arrive on some separate channel?**

Neither assumption holds. Progress updates belong to Claude's thinking feature on the Claude API, and whether you get them depends on the model, so confirm that the one you call writes them. They show up as blocks within the response, and they can be streamed. Plan for one more case as well: a response can stop early, and code that reads progress updates needs to handle that. The progress updates reference in the Claude Platform docs covers which models write them, where the blocks sit, how they stream, and how to handle responses that stop early.